The API key exception in a Claude Console organization is an admin's decision to let API keys perform Admin API sensitive actions, meaning requests that change access, weaken protections, or move data. Two situations justify it: a tool that is unable to send an access token, or an automated job that must manage admins. It comes with a cost. While the exception applies, whoever finds a leaked key gains the same ability to perform those sensitive actions.